**Test users** is the list on your test app that must include the Claude account you use to check sign-up from a connector, part of signing in with Claude (beta). That account has a second condition: its email address can't already have an account on your test server. Deploy your changes to the test server before you start, and run the check in a browser that isn't logged in to your product.